A platform engineer at a travel-booking company tracks the end dates of the team's Claude credentials in a hand-edited wiki table, which keeps falling out of date. He wants a dependable warning before anything lapses.

Claude Platform exposes Developer API key expirations in three ways. Anthropic emails the key's creator before it expires, provided the key lasts at least 3 days, so the 3-hour and 1-day presets fall below that threshold. The API keys table in the Claude Console shows each key's expiration. The Admin API, which is used to manage an organization, reports each key's `expires_at` on List API Keys and Retrieve API Key.

He can replace the wiki table with a scheduled script that calls List API Keys, reads `expires_at`, and flags keys nearing their end. Rotating early matters because an expired key returns a 401 `authentication_error` and can't be turned back on.